**Design note: how claude.ai connectors reach self-hosted sessions**

*Context.* Claude Code self-hosted environments, in public beta for Team and Enterprise plans, run cloud sessions on a customer's hosts. A runner process spawns Claude Code as a child for each session. Connectors configured on claude.ai can reach those sessions as MCP servers.

*Delivery is server-driven.* When connector delivery is enabled for the organization, Anthropic's control plane sends the connectors through server-provided MCP configuration, routed through `api.anthropic.com`. The child makes no attempt to fetch connectors itself, because its OAuth token has no scope for that. Only interactively created sessions get this delivery. Sessions created programmatically, such as CLI dispatches, need their MCP servers from another source.

*Name collisions.* If a session received a connector, a server with the same name from the host's `.claude.json` or from a repository's `.mcp.json` isn't connected. A team that wants both must rename its own server.

*Interaction with the managed MCP file.* An enterprise-scope `managed-mcp.json` on the runner host changes the picture. Its path is `/etc/claude-code/managed-mcp.json` on Linux and `/Library/Application Support/ClaudeCode/managed-mcp.json` on macOS. With the file present, Claude Code loads its servers and skips those the control plane delivers, connectors among them, apart from a few exceptions. An operator can see what was skipped in a warning on the child's stderr, captured by the runner at the `debug` log level.

*Version history.* Before Claude Code v2.1.229, sessions on such hosts didn't skip the delivered servers. They exited at startup with this message:

```
You cannot dynamically configure MCP servers when an enterprise MCP config is present
```